Traditional compaction, as the Claude Cookbook's Python recipe "Session memory compaction" describes it, is a way to keep a long Claude conversation within its context limit by summarizing it. The application lets turns accumulate and generates a single summary once the token threshold is reached. The recipe calls this approach slow: at the moment the context limit is hit, the user has to wait for the summary before the conversation can continue.